# Pull request: move the ticket assistant from Claude Sonnet 5 to Claude Sonnet 5.5 (Python)

**Existing conversations.** Claude Sonnet 5.5 reads `thinking` blocks from Claude Sonnet 5, as well as from Claude Opus 4.8, Claude Haiku 4.5, earlier models and Claude Haiku 5.5, so open tickets keep their reasoning. A rollback is not symmetric. Claude Sonnet 5 cannot read the new blocks; the other models that can are Claude Opus 5.5, Claude Fable 5.2, Claude Mythos 5.2, Claude Opus 5.6 and Claude Sonnet 5.6.

**New exposure.** Agents can correct an earlier message in a ticket. Claude Sonnet 5.5 runs the prefix check, which compares the conversation before a replayed block with what the block's signature recorded; Claude Fable 5.1 and Claude Opus 5.5 run it too. As observed on 2026-09-29, an edit yielded a 400 with `prefix_mismatch_behavior` at `"error"`, a `prefix_binding_mismatch` drop at `"drop_block"`, and a `thinking_mismatch_allowed` entry with the field unset.

**Thinking type.** We use `"between_tools"`, which takes the place of `"disabled"` on this model. It does not accept `block_binding` (sending both is a 400), so `drop_block` is unavailable. The choices are an append-only history or stripping thinking from the edited turn onward. This change does the latter:

```python
def strip_thinking_from(messages, edited_index):
    result = list(messages[:edited_index])
    for message in messages[edited_index:]:
        content = message["content"]
        if isinstance(content, list):
            content = [b for b in content if b["type"] != "thinking"]
        result.append({**message, "content": content})
    return result
```

**Verification.** Requests carry the preserved-thinking beta header and no `block_binding`. On a request that gets no error, the header alone lists any block that failed the prefix check as `thinking_mismatch_allowed`, which would reveal an edit path that skips the helper.